Higher effort does not pay evenly at each step. In one Anthropic measurement, going from `low` ($1.50 USD per task, 54.5%) to `medium` ($2.20 USD, 55.0%) gave 0.6 points, and the 95% interval of -0.6 to 1.8 spans zero. Only `high` ($4.86 USD, 57.7%) clearly beat `low`, by 3.3 points (1.7 to 4.9) at 3.2 times the spend. These are pre-release results for Claude Fable 5.2 on the 44 DeepResearch Bench II research tasks answered by all settings and fully graded.